**Compaction and thinking-block prefix checks**

Compaction at a token threshold does not exempt later edits from prefix checks on thinking blocks. Anthropic tested this on November 9, 2026, on the Claude API with Claude Opus 5.5 and Claude Fable 5.2, adaptive thinking, `prefix_mismatch_behavior` set to `"error"`, and a 50,000-token trigger. The reply held a compaction block followed by a thinking block. Sent back with one new user turn and no other change, it succeeded. Adding one tool to `tools`, or rewording the system prompt, got a 400 error.